"Put the doctrine in the skill" is an instruction to contributors in the Claude for Legal contributing guide. It asks for the actual checklist inside a skill's instructions, and it rejects a pointer of the "and also think about" kind. Two examples illustrate it: if a skill's mode covers patents, it should cover design patents, and if it covers overtime, it should cover the regular-rate formula.